On the Claude API, the Messages API list for fast mode has three available models and one in research preview. Claude Fable 5.2, Claude Mythos 5.2 and Claude Opus 5.5 are the available ones, and Claude Opus 5 is the research preview. Fast mode increases output tokens per second by up to 2.5x without changing the model's intelligence or capabilities. Claude Opus 5.6 supports the feature on Google Cloud platforms, but the Claude API's list does not include it.